`auth_token` is a sensitive argument of the Anthropic Terraform provider whose content depends on `platform`. It is a bearer token in general, a Google access token when `platform` is `google_cloud`, and an API key when `platform` is `aws`. When `platform` is `anthropic`, the `ANTHROPIC_AUTH_TOKEN` environment variable can also set it. It isn't available on `bedrock`, and it conflicts with `api_key` and `profile`.